**Tool use on Amazon Bedrock and Vertex AI: did it stay in beta longer than on Anthropic's own API?**

No, the three platforms were covered by one announcement. On May 30, 2024, tool use (letting Claude call tools during a request) came out of beta across the Claude API, Amazon Bedrock, and Vertex AI, with no beta header required. If a tutorial or an old integration attaches a beta header only to switch on tool use, it reflects the period before that date. Some related additions have their own, later dates: the option to disable parallel tool use arrived on October 3, 2024, and Anthropic-defined computer use tools followed on October 22, 2024.